Safety and reliability are the two design aims that Anthropic names when it introduces its models to financial institutions planning agent deployments on Amazon Bedrock. It calls them a family of foundational models and characterizes them as state-of-the-art. That family is Claude, and the description is Anthropic's own, given in its financial services guide to building autonomous AI agents.